**Doesn't Rocket Money expect everyone to end up with one all-purpose AI agent?**

No, the company's stated hypothesis points the other way. Aaron Dignan, VP of Product & AI at Rocket Money, said in a Q&A with Anthropic that the company expects people will eventually hire a handful of specialized agents for the major roles in their life, rather than have one agent for everything. He reasoned by analogy: "Even a billionaire wouldn't hire one person to handle their food, their health, their money, and their business." Dignan was answering a question about where the company wants to take Rowan, its Claude-based financial assistant, and he presented the view as a hypothesis.